A support analyst at a university computing centre is asked to approve the job scripts that a protein design group will generate. She wants to know what each script will contain.

In Route B of Binder Gauntlet, the plugin in Anthropic's anthropics/life-sciences repository, each GPU step on Slurm is a short batch script that the Claude Code session writes under `jobs/`. The session submits it with `sbatch --wait`, so the command returns when the step ends. Each script names the partition, `--gres=gpu:<n>`, `--cpus-per-task`, `--mem`, `--time` and whatever account or QoS options the site requires. It activates the tool environment on its first line and writes its log beside itself. The cluster README flags two details that the analyst can confirm for the group: the `--gres` spelling and the time format that the site expects.